**Q: Once I've spotted a market trend, what should I actually work out about it? Does the product-management plugin have a checklist?**

It does. The Trend Analysis Framework in the competitive-brief skill of Anthropic's product-management plugin asks six questions of each trend:

1. What is changing? Describe it clearly and specifically.
2. Why now? The driver may be technology, regulation, behavior or economics.
3. Who is affected? Name the customer segments or market categories.
4. What is the timeline? It may be happening now, in 1-2 years, or in 3-5 years.
5. What is the implication for us? This concerns how the trend should influence product strategy.
6. What are competitors doing in response?